**Naming the environment variable in a vault credential**

`API_KEY_2` and `_TOKEN` are valid variable names for a vault credential of type `environment_variable`, while `api_key` (lowercase) and `2ND_KEY` (leading digit) are not. The rule is the pattern `^[A-Z_][A-Z0-9_]*$` with a length of 1 to 255 characters. Choose with care, because the name can't be changed once the credential exists. When creating the credential with the beta Claude API endpoint `POST /v1/vaults/{vault_id}/credentials`, you pass this name as `auth.secret_name`.